A site reliability engineer is sure she picked "Yes, and don't ask again" yesterday, but Claude Code stops to request approval for the same tool today.

Her choice was saved. It became an `allow` rule in her local settings file, `.claude/settings.local.json`, which applies to her alone in that one project. The prompt returns because an `allow` rule in the local file doesn't outrank an `ask` rule from a project file or from managed settings, the ones her organization deploys.

To confirm the cause, she can run `/status` to list the settings files Claude Code loaded, then look in the project's `.claude/settings.json` for an `ask` rule covering that tool. If the project file has none, the rule may come from a managed source. While the `ask` rule stands, picking the same option again won't silence the prompt.